**Resending after `schema_enforcement_failed`**

`schema_enforcement_failed` is the Claude API stop reason, on models later than Claude 5.5, for a structured outputs response that didn't match its schema. It doesn't mean the request was invalid, so a second attempt can succeed. After you discard the response, send the request again from your own code. On a message thread, put the retry in a new create request. Server tools might already have run during the first attempt, and they can run again on the retry.